HubSpot Sales is a plugin listed in the Claude plugin marketplace at claude.com/marketplace/plugins/hubspot-sales. It lets a person run their HubSpot sales workflow directly from Claude. The plugin does this by adding skills that, in the words of its listing, "cover the full sales day". Those skills include importing contacts and deals into HubSpot, getting a prioritised morning brief, preparing for calls, drafting follow-ups, logging calls and reviewing the pipeline.